You may never have typed a non-standard keyword by hand and still receive a 400 for one from Claude Opus 5.6 or Claude Sonnet 5.6. These models' structured outputs requests fail that way when the schema holds a keyword outside JSON Schema, and the Claude SDKs do not strip such keywords from strict tools or raw schemas. Inspect the schema that is actually sent, and trace stray keywords to three possible origins: an MCP server's schema, `.meta()` in Zod, or `json_schema_extra` in Pydantic.